A free transit app wants to rewrite thousands of terse delay notices into friendly sentences every day, on almost no budget. The developer has seen the numbers for Claude Mythos 5.1 ($10 input, $50 output per million tokens) and fears that a large context window always costs that much.

Claude Haiku 5.5 shows otherwise. Its pricing starts from $0.10 for input and $0.50 for output per million tokens. The word "from" marks these as starting prices, so the full price list is worth checking before forecasting. The model has a 1M-token context window, 128K max output on the synchronous Messages API and a June 2026 reliable knowledge cutoff, the same three values as Claude Mythos 5.1.

Two settings differ. Effort, the parameter that steers thinking, defaults to `medium` on the Claude API. Thinking on Claude Haiku 5.5 is listed as "Adaptive", without the "always on" label that Claude Mythos 5.1 carries.